**Q: What lookups go into an S&P Global Sales/BD tear sheet?**

The Sales/BD reference in the S&P Global plugin's tear-sheet skill tells Claude to start with three queries and follow up if results are incomplete.

1. **Query 1, company profile and financials**, covers the last 2 fiscal years and feeds the Header, Company Overview and Financial Snapshot.
2. **Query 2, strategy and earnings**, asks about the most recent earnings call and feeds Strategic Priorities.
3. **Query 3, relationships and news**, feeds Key Relationships and Recent News.

Query 2, for example, is worded this way, with the prospect's name in place of the bracket:

```
[Company] most recent earnings call strategic priorities CEO commentary guidance key initiatives
```